**My understanding is that the Sent connector caps contact creation at 10 numbers per call. Is that correct?**

That is correct. Through the Sent connector, Claude creates contacts from phone numbers, and each call accepts up to 10 of them. Claude can also list your contacts, view one, or delete one. For a look at how messaging is performing, it can check message counts and success rates broken down by channel. The five contact tools in the connector are `contacts.create_many`, `contacts.list`, `contacts.get`, `contacts.delete` and `contacts.message_summary`.